Prototyping on the Claude API and deploying on Google's cloud forces no model change for an agent that keeps thinking blocks across an API-written summary. Whether the prototype uses Claude Haiku 5.5, Claude Sonnet 5.5 or 5.6, Claude Opus 5.5 or 5.6, Claude Mythos 5.1 or 5.2, or Claude Fable 5.1 or 5.2, that model is also listed for the compaction and preserved thinking beta (Messages API) on Claude Models on Google Cloud (Google managed).